**My verifier polls the feed and immediately asks for each event's inclusion proof. Occasionally the newest one returns 404. Bug in my code?**

Probably just timing. In the Access Transparency transparency log (beta), an inclusion proof ties an event to a checkpoint, the signed statement covering the log's entries so far. An event can be served moments before a checkpoint covering its position is published, and in that gap the proof request returns `404`.

A covering checkpoint follows shortly, so have your code wait briefly and try again. Track how long each proof has been missing, though. When an event's proof is still unavailable a day later, that is an anomaly and you should escalate it.